Before a product launch, a founder named Ravi wants to try a faster, punchier cut of his announcement video, but he worries about wrecking the version he already likes and about not seeing what a change actually did. Cardboard, the AI video editor plugin for Claude, handles both concerns according to its marketplace listing. Every edit plays in the chat, so Ravi can watch the tighter cut as soon as it is made instead of guessing at the result. The listing also states that any change can be undone. If the faster pacing loses a line he needed, he can undo that change and try a different one.